`~~chat` is the placeholder for the chat category in the Enterprise Search plugin of anthropics/knowledge-work-plugins, and it refers to whichever chat tool the user connects. Slack is the included server for this category. The connector table in the plugin's CONNECTORS.md names two other options for chat, Microsoft Teams and Discord.